**The Matter type section of `matter.md`**

Matter type is one of the headings in the `matter.md` template of the matter-workspace skill, part of the product-legal plugin in Anthropic's claude-for-legal repository. `matter.md` describes a single matter, meaning one client engagement. The template offers seven options for this heading and asks for a one-line rationale:

```markdown
## Matter type

[vendor MSA | customer agreement | NDA | SaaS subscription | amendment | renewal | other — with one-line rationale]
```